**A well-formed user profile ID rejected on Foundry**

A correctly formatted end-customer ID can still produce a `400` `invalid_request_error` when you call Claude through a Microsoft Foundry deployment hosted on Anthropic. Two organizations are involved: the one where the user profile (Anthropic's per-customer attribution record) was created, and the one holding the Foundry resource. If they are unlinked, the user profile ID check fails. The missing organization link is therefore something to look for when the `uprof_` value itself is well formed.